The bash tool in the Python orchestration mode example for the Claude API executes commands written by the model directly on your machine, with no sandbox. Orchestration mode is a session-level switch that makes the model fan work out to parallel subagents by default, so several agents with this shell access run at once. Choose a directory and environment that you are comfortable exposing when you run the example. Before adapting it for anything beyond local experimentation, add sandboxing.